At a consulting firm, partners want engagement managers to produce written reports and presentation decks with Claude, while new interns should only read what the managers pass along. On a Claude Enterprise plan, two custom role capabilities cover this. Docs gives members the ability to create docs with Claude Docs, and Slides gives them the ability to create slide decks with Claude Slides.

The firm's admin opens Organization settings > Roles, turns on Docs and Slides in the managers' role, and leaves both off in the interns' role. Interns lose nothing as readers: a member without Docs can still open docs shared with them, and a member without Slides can still open shared decks. The interns' member role must be set to "Custom" for these custom roles to govern their access.